# Walkthrough: rotating a setup-created MCP tunnel CA under Argo CD

Argo CD installs of a Claude Enterprise MCP tunnel borrow the Helm instructions wherever Argo CD has none of its own, as `kubectl apply` and Kustomize installs also do. This walkthrough covers the points where an Argo CD team differs while replacing a certificate authority (CA) that the tunnel's setup component created. It applies only if no certificate was supplied, meaning neither `caSecret` nor `serverCertSecret` is set.

## Inspect the Application

Helm users check `values.yaml`; Argo CD users check the Application. Correct anything that differs from these three conditions:

- `tunnel.domain` has a value.
- `setupTokenSecret` is the only entry in `certificates`, and it names the `tunnel-setup` Secret.
- `setup.skip` is not `true`.

## Clear the CA

By this point the old fingerprint is recorded, the setup token is in `tunnel-setup`, and the tunnel has room under its two-CA limit. Argo CD has no special step here, so run the Helm command, substituting your install's name if it isn't `mcp-tunnel`:

```bash
kubectl -n mcp-tunnel patch secret mcp-tunnel \
  -p '{"data":{"ca.crt":null,"ca.key":null,"ca-pending.crt":null,"ca-pending.key":null}}'
```

There is no way back from this patch, and the server certificate can't be renewed until setup passes. Go straight to the next step.

## Sync

A Helm install reruns setup with `helm upgrade` at its recorded chart version and digest, with no further edit. An Argo CD install starts a manual sync in its place.

## Read the result

A failed setup has to be corrected and rerun before anything else. Traffic is a poor signal: the proxy keeps serving its current certificate until that one expires, and the daily renewal stays quiet about the problem until 30 days before that date.